`--profile` on `ant auth login` names the profile that Claude's `ant` CLI stores the sign-in under. If no profile has that name yet, the sign-in creates it:

```bash
ant auth login --profile work
```

A profile holds on to its organization and workspace for later sign-ins, so a new profile is one way to work in another organization or workspace. The other way is to change the organization or workspace of the existing profile and then sign in again.